Skills from the anthropics/skills marketplace are used in Claude Code simply by mentioning them, once the plugin that contains them has been installed. The repository's README gives an example for the `document-skills` plugin. With it installed, a user can ask Claude Code something like: "Use the PDF skill to extract the form fields from `path/to/some-file.pdf`".